Permission modes differ between the Claude Code CLI and the Code tab of Claude Desktop. The CLI has all of them, `dontAsk` included. In Desktop, the Code tab offers Manual, Accept edits, Plan, and Auto, and `dontAsk` is offered there only when you set it as the default. Bypass permissions is a further Desktop mode whose availability depends on the plan.